**Send Events, List Events and Stream Events (Claude API beta)**

Send Events, List Events and Stream Events are the three session-level event endpoints in the Claude API beta. The first two share a path and differ only in HTTP method, with `POST` for sending and `GET` for listing. Stream Events is a `GET` request that appends `/stream` to the events path. In each, `{session_id}` identifies the session.

```
POST /v1/sessions/{session_id}/events          Send Events
GET  /v1/sessions/{session_id}/events          List Events
GET  /v1/sessions/{session_id}/events/stream   Stream Events
```